**The revoke response and its list of ended connections**

The revoke response from `https://auth.claude.com/v1/oauth/revoke` reports its work in `revoked_connection_ids`, which names each connection that this request ended. The list is empty when the request found nothing to end. The usual causes are a connection that had already ended or an ID that was unknown. Because of this, sending the same `connection_id` again is safe. For confirmation, check whether the customer is still linked by calling `GET /v1/user_profiles/{id}`. The endpoint serves Linked billing in Claude Platform OAuth, a beta service.